**Searching for a retention setting to copy over**

While porting a screenwriting assistant from Amazon Bedrock to Claude Platform on AWS, an engineer looks for the Bedrock setting that stops Anthropic from keeping prompts, intending to copy it across.

Anthropic's Zero Data Retention (ZDR) program does not apply on Bedrock, where AWS is the data processor and Anthropic does not retain inference inputs or outputs, so there is no ZDR arrangement there to carry over. On Claude Platform on AWS, ZDR is opt-in. It follows the first-party Claude API policy and is requested through the Anthropic account representative.

Any production workload that depends on data-retention guarantees should wait for two confirmations: that ZDR is enabled for the organization, and that it applies to the models in use. The second matters because Covered Models, including Claude Opus 5.6, require 30-day retention unless the organization qualifies to use them under ZDR.